**Declared my issue tracker's MCP server on the agent in Claude Managed Agents: type, name, URL. Is the setup finished?**

The agent side is finished, but authentication isn't. An entry in the agent's `mcp_servers` array declares `{type, name, url}` and nothing else, so there is no place in it for a token.

Each MCP server needs a credential in a vault, the Managed Agents resource that stores credentials. Create it with `client.beta.vaults.credentials.create`, then attach the vault to the session through `vault_ids`. For OAuth, Anthropic auto-refreshes tokens using the stored refresh token.

Check this before you create the session. A session with a missing credential discovers the gap mid-run, then flails and gives up.